**Three switches vanish from the setup screen**

A help-desk trainer follows her own onboarding checklist for a third-party (3P) deployment of Claude Desktop. One step says to flip the Chat, Cowork and Advanced file analysis switches in the Setup window, but she can't find any of them.

They were removed. For 3P deployments, Claude Desktop v5.1231.0 (2026-11-10) took the Chat, Cowork and Advanced file analysis switches out of the Setup window, starting at 12:00 PM PT on November 10, 2026. A single control took their place: the Unified Claude switch, which sets `desktopHome`.

She replaces the three-switch step in her checklist with one about the Unified Claude switch, and notes `desktopHome` beside it so that administrators know which setting it changes.